To stop lower levels from altering a Claude for Government Config setting, an administrator expands it, selects **Must use this value**, and saves the change. This option exists on the tenant Config page and at both group levels, tenant-wide and organization, though the organization group level offers it for only three lists. Anyone working further down finds a **Locked by** label naming the level responsible. The step is unnecessary for settings that only a tenant administrator can set. The control these steps create is called a lock.